A researcher named Elias returns to a Claude Code conversation and finds a line he didn't type. It says that a background agent `was carried into this session and not resumed`. He had asked for a survey of logging libraries earlier and now wonders whether it is still being prepared somewhere.

The notice names a background subagent, a helper agent working on part of the task, that isn't running in this session. It is a message that users of background sessions and agent view (in research preview) can come across in a conversation.

Elias doesn't have to relay it. Claude sees the notice and replies on its own, so his first step is to read that reply. If he still needs the subagent's work afterwards, he asks Claude for it, for example by typing `I still need the logging library survey, please get it done`.